A listing of a memory store in Terraform can be adjusted in five ways: by path with `path_prefix`, by how far down to go with `depth`, by count with `max_items`, by whether content is included with `view`, and by extra beta header values with `betas`. All five are optional. Results arrive in the read-only attribute list named `items`. These belong to the Anthropic Terraform provider's `anthropic_beta_memories` data source.

```hcl
data "anthropic_beta_memories" "projects" {
  memory_store_id = "memstore_..."
  path_prefix     = "/projects/"
  view            = "full"
}
```